`/validate-data`, a skill in the data plugin of Anthropic's knowledge-work-plugins repository, includes three calculation checks on joins, metrics and totals in its QA checklist. "Join correctness" asks whether JOIN types are appropriate (INNER vs LEFT) and whether many-to-many joins have inflated counts. "Metric definitions" asks whether each metric matches how stakeholders define it, with any deviations noted. "Subtotals sum" asks whether the parts add up to the whole where that is expected, and calls for an explanation, such as overlap, when they don't.